**Q: I made an API key in the Bedrock console and pushed it to our pilot group, but Claude Desktop gets an authorization error on every request. Did I skip some setup on the laptops?**

The bearer-token approach needs nothing on the laptops. When Claude Desktop on 3P (third-party inference) uses Amazon Bedrock with a bearer token, you generate an API key in the Amazon Bedrock console and place it in the managed configuration as `inferenceBedrockBearerToken`. There is no per-device preparation.

Check the IAM principal behind the key. That principal must be allowed the `bedrock:CallWithBearerToken` action. Without it, the key is created successfully, yet requests return an authorization error. The key is a shared, long-lived secret, which suits a proof of concept or a single team and is not recommended for broad rollout.